**A consultant switching models to squeeze in more material**

Rafael keeps client research in a classic Claude project. It holds only a few hundred files and is far below 10GB, yet an indicator shows it nearly full. He tries selecting a different model, hoping for more room.

The indicator is the project's capacity bar, which displays its total content limit. This limit is separate from the 2000-file count and the 10GB storage cap, and a project may hit it before either of those. Changing models won't move it, since it is identical whichever model is selected.

The content limit also isn't the same thing as Claude's context window. On paid plans, a project can usually hold more than the context window, because Claude automatically searches larger projects. The new version of projects has different limits.